After finishing setup of the `product-legal` plugin from anthropics/claude-for-legal, a legal operations manager wants to open the file holding the team's answers and read it himself. The cold-start interview writes the completed practice profile, the plugin's record of how this legal team works, to one config path:

```
~/.claude/plugins/config/claude-for-legal/product-legal/CLAUDE.md
```

If the parent directories do not exist yet, the `cold-start-interview` skill tells Claude to create them. The layout of the file follows a template that ships with the plugin at `${CLAUDE_PLUGIN_ROOT}/CLAUDE.md`, which Claude uses as the section scaffold. So the manager should look for his finished profile at the config path, while the plugin-root file is only the template the sections come from.